Matryoshka learning produces embeddings that hold coarse-to-fine representations inside a single vector. Voyage AI models that support multiple output dimensions generate embeddings of this kind, and `voyage-code-4` is one of them. To receive a shorter vector straight from the API, pass `output_dimension`. In the `voyageai` Python package:

```python
import voyageai

vo = voyageai.Client()
result = vo.embed(
    ["Sample text 1"],
    model="voyage-code-4",
    input_type="document",
    output_dimension=256,
)
```

Without that argument, `voyage-code-4` returns 1024 dimensions.